**Blocking URL-loaded images and PDFs for a self-hosted server**

Suppose you want to stop images and PDFs from being loaded by web address for your self-hosted Claude Managed Agents server. Find out which organization the server's Developer API key belongs to, and ask an admin of that organization to act. Weigh the side effect first, because all other applications in the same organization are affected too. The control is in the Claude Console, where images and PDFs by URL can be turned off.